# Four simplifications to reject in a Claude fan-out

Anthropic's Python SDK orchestration mode example runs subtasks as parallel Claude API subagents and records finished results in a journal, a local JSON file at `JOURNAL_PATH`. Several lines look removable during cleanup. Each protects something.

```python
result = compute()
try:
    with _journal_lock:
        journal = _load_journal()
        journal[key] = result
        temp = f"{JOURNAL_PATH}.tmp"
        with open(temp, "w") as file:
            json.dump(journal, file)
        os.replace(temp, JOURNAL_PATH)
except OSError as error:
    print(f"[journal] write failed: {error}", file=sys.stderr)
return result
```

**"Write straight to the journal, without the lock."** Many fan-out threads save results. `_journal_lock`, a `threading.Lock`, admits one at a time, and the reload inside it picks up entries that other threads added. Dumping to the `.tmp` file and calling `os.replace` makes the swap atomic on POSIX and on Windows.

**"Let file errors propagate."** By then the subagent's tokens are spent. The `except OSError` branch logs the failure and still hands back `result`. Reading is equally tolerant: `_load_journal` yields `{}` for a file that won't open or holds invalid JSON.

**"Drop the per-call timeout."** Each subagent request passes `timeout=REQUEST_TIMEOUT_SECONDS` (600 in the example). With that bound, a lost connection harms one subagent instead of hanging the entire run.

**"Merge the two limits."** `MAX_TOTAL_SUBTASKS` caps the prompts accepted per fan-out, while `MAX_CONCURRENT` (10) caps those in flight, so the model can plan a long backlog without launching all of it. The PHP port ignores `MAX_CONCURRENT` and runs sequentially. Keep the failure isolation too: a subagent that fails becomes an error string, and the remaining subtasks proceed.